A test automation contractor wants a clean run of Claude Code that ignores the company's standard tool servers and uses only his own. He adds `--strict-mcp-config` to his launch command, and Claude Code exits immediately. Suspecting his laptop, he tries the same thing in a cloud session on the company's host and gets the same result.

Both machines carry `managed-mcp.json`, the file through which administrators hold exclusive control over which MCP servers Claude Code loads. The `--strict-mcp-config` flag asks to replace that managed set. When a `managed-mcp.json` that Claude Code can read and parse is deployed, passing the flag makes Claude Code exit at startup, on a workstation and in a cloud session alike.

This differs from `--mcp-config`, which exits on a workstation but only causes servers to be skipped in a cloud session. To start a session, he drops `--strict-mcp-config` and works with the managed servers.